# How to fix PortAudio and playback errors in the ElevenLabs <> Claude voice assistant

The ElevenLabs <> Claude cookbook lives in the `third_party/ElevenLabs` directory of the anthropics/claude-cookbooks repository on GitHub. It builds a low-latency voice assistant by pairing ElevenLabs' speech-to-text and text-to-speech APIs with Claude's responses. Its script records from the microphone with the sounddevice Python package, and FFmpeg decodes the streamed MP3 audio.

The cookbook's README classes errors like `ImportError: PortAudio library not found`, along with audio playback failures, as dependency issues. The remedy has two steps.

**Step 1: install PortAudio and FFmpeg on the system.**

On macOS, one `brew` command covers both:

```bash
brew install portaudio ffmpeg
```

Ubuntu and Debian users install them with `apt-get`. Note that the PortAudio package there is called `portaudio19-dev`:

```bash
sudo apt-get install portaudio19-dev ffmpeg
```

Windows takes a manual route. Download and install FFmpeg from ffmpeg.org (https://ffmpeg.org/download.html), then add FFmpeg to the system PATH. The README gives no separate PortAudio command for Windows and says that PortAudio typically installs automatically with sounddevice there.

**Step 2: reinstall the Python dependencies.**

Whichever operating system is in use, the README's last instruction for this problem is the same:

```bash
pip install -r requirements.txt
```

The order in the README is system dependencies first and Python packages second.